**Misspelled managed keys on macOS in Claude Desktop on 3P**

Managed keys in a macOS profile are read by name in Claude Desktop on third-party (3P), the app configured for third-party inference. A misspelled key is silently ignored, and no error is reported. If the in-app configuration window (**Developer → Configure Third-Party Inference…**) is still editable, no recognized key reached the app, even when the MDM shows the profile as delivered. An editable window is expected only for a profile that deliberately sets just app-behavior keys.